A market researcher's Windows app joins clients' focus groups on Zoom as a guest and asks the host whether it may record to disk. Her colleague, writing the code, asks what answers can come back.

According to the Windows local-recording guide of the partner-built Zoom plugin in Anthropic's knowledge-work-plugins repository, the Zoom Meeting SDK reports the outcome of a local recording permission request with the `RequestLocalRecordingStatus` enum. It has four values: approved, denied, timed out, and no status.

```cpp
enum RequestLocalRecordingStatus {
    LocalRecordingRequestStatus_Granted,   // Request approved
    LocalRecordingRequestStatus_Denied,    // Request denied
    LocalRecordingRequestStatus_Timeout,   // Request timed out
    LocalRecordingRequestStatus_None       // No status
};
```

The app makes the request with `RequestLocalRecordingPrivilege()`, and the result arrives in the listener's `onLocalRecordingPrivilegeRequestStatus` callback. Because denial and timeout are separate values, the app can tell the researcher which of the two happened.